Research on a customer question can reach beyond a company's own systems. Web search turns up official documentation, blog posts and community forums. Public knowledge bases, help centers and release notes add more, and so do the third-party docs of integration partners or complementary tools. All of this outside material is ranked fourth of five tiers, under the label external sources, in the customer-research skill that Anthropic includes in its customer-support plugin.